**Q: A memory already exists in one of our stores and wasn't created by Terraform. How do I bring it under the Anthropic Terraform provider?**

Use `terraform import` with the `anthropic_beta_memory` resource, which supports import. The identifier is composite: the memory store's ID and the memory's ID, joined by a slash, with the store first.

```shell
terraform import anthropic_beta_memory.example_beta_memory '<memory_store_id>/<memory_id>'
```

Replace `<memory_store_id>` with the ID of the store that holds the memory, which has the form `memstore_...`. Replace `<memory_id>` with the memory's unique ID, which has the form `mem_...`. The second part is the ID and not the memory's path. `example_beta_memory` stands for the name of the resource in your configuration.